**Escaped `&lt;system-reminder>` tags and combined hook context**

The text `&lt;system-reminder>` is what Claude sees when a Claude Code hook's context string contains `<system-reminder>`, and closing system reminder tags are escaped as well. Separately, when two or more hooks supply context for the same event, none of the values is dropped in favor of another, and all of them reach Claude. Both behaviors apply to strings that hooks return in `additionalContext`.